Processing 10,000,000 input tokens per minute on the Claude API is possible under a limit of 2,000,000 input tokens per minute (ITPM). It takes an 80 percent cache hit rate: 8M tokens are read from cache and fall outside the default ITPM count, while 2M uncached tokens fill the limit. Those 8M tokens are charged at the model's cache read rate, a fraction of the base input price that varies from model to model. The feature behind this gain is prompt caching.